One summary of a sublease could dwell on rent and dates, another on maintenance duties, and neither would be the single correct version. That openness makes it hard for Claude to choose what to include if the developer offers no guidance. The remedy is to identify the specific information wanted and state it to Claude, the step of determining the details to extract in a legal summarization project.